`AnthropicSelfHostedEnvironmentAccess` is a managed policy for Claude Platform on AWS that includes the AWS IAM action `aws-external-anthropic:ProcessEnvironmentWork`. A self-hosted sandbox worker needs that action to handle environment work items: polling for them, acknowledging them, sending heartbeats, stopping them and posting results. Grant `ProcessEnvironmentWork` only to principals that run self-hosted environment workers.